# How long it took: reported durations for Claude Tag, shortest to longest

Anthropic's Claude Tag guide for startups, dated November 13, 2026, records several time figures for Claude Tag, which puts Claude in a team's Slack channels with access to connected tools. Each figure below comes with its reporter and its conditions.

**A minute or two.** This was the typical response time in one of Anthropic's own data channels, where Claude Tag answered more than 75% of posted questions over a month. Anthropic's setup relies on governed data and on the definitions that its analysts use. Those definitions sit in a versioned repo, and Claude reads them again in every conversation.

**Fifteen minutes.** Stefan Mandaric, co-founder and CTO of the law firm Moritz, asked Claude to recommend use cases for each team. In that time it read the firm's Slack channels, Linear issues, Notion SOPs, Drive and Metabase dashboards, and it published 25 recommendations. Mandaric said that 18 of them worked with no further setup and became the rollout plan.

**Under 30 minutes.** Orderful CTO Piers MacDonald gave this as the time needed to connect Claude Tag, counted from after the guardrails existed. He listed a semantic layer that constrains the SQL, CI that gates the builds, and a process for agreeing on definitions. Without them, he warned, "you get confident-looking wrong answers."

**Hours, down from days.** Recurring reporting prep shrank by this much for Daisy Zhang, head of growth marketing at Descript. She said that she once wrote complicated SQL and refreshed the numbers manually every week or month. Several data-team dashboards have since been replaced by her own Claude artifacts, which she no longer refreshes by hand.